**What should I call my MCP server if I have one in Python and one in TypeScript?**

The naming pattern depends on the language, according to the MCP server best practices reference in the mcp-builder skill of Anthropic's anthropics/skills GitHub repository. A Python server takes the form `{service}_mcp`, lowercase with underscores, giving names such as `slack_mcp`, `github_mcp` and `jira_mcp`. A Node or TypeScript server takes the form `{service}-mcp-server`, lowercase with hyphens, as in `slack-mcp-server` or `github-mcp-server`. Two servers wrapping GitHub would therefore be `github_mcp` in Python and `github-mcp-server` in TypeScript.